**Why a key stored in `.env` isn't picked up**

An API key that sits only in a `.env` file has not yet reached the environment of the running process. That process environment is where the Claude Agent SDK looks for `ANTHROPIC_API_KEY`, and the SDK does no automatic `.env` loading. Loading the file is the developer's job, and it must happen before the SDK is called. The `dotenv` package is one tool for doing so.